The Claude API's `inference_geo` parameter, which sets where model inference runs for a Messages API request, is supported on Claude 4.6 and later models. Claude Opus 4.6 (`claude-opus-4-6`) and Claude Sonnet 4.6 (`claude-sonnet-4-6`) both accept it, as do newer models such as `claude-opus-5-6`. A request that includes `inference_geo` and targets an earlier model returns a 400 error.